Diego builds the internal admin screen for a grant-writing service and needs a column type for each customer detail that comes back from Anthropic.

Those details live in `external_user_details` on the Claude API's beta `BetaUserProfile`, the record returned by `POST /v1/user_profiles`:

- `account_status`: `active`, `suspended` or `blocked`, describing the account on Diego's platform.
- `entity_type`: `individual`, `business`, `non_profit` or `government`.
- `country`: an ISO 3166-1 alpha-2 code such as `US`.
- `email_hash` and `name_hash`: hashes computed by the platform.
- `onboarded_at`: when the entity opened its account with the platform, in RFC 3339 format (UTC).
- `reference_id`: the platform's own reference for the entity, such as `user_12345`.

Every column should allow `null`, the value until the platform supplies one. Anthropic doesn't verify these details, and the legacy `user-profiles-2026-03-24` and `user-profiles-2026-08-18` beta headers omit the object.